**"Ask me first" is a request, not a lock**

A genealogy site transcribes boxes of scanned parish records. The product owner asks whether the agent can be forced to wait for a click before it spreads a job across many agents.

With dynamic workflows in Claude Managed Agents (beta), it can't. A workflow run is a background program, written by the agent, that runs many agents and combines their results. Once `workflows` is enabled, the agent determines when to start a run, and no approval step comes before it. The system prompt can ask for a pause:

```text
Before you start a run, describe its phases and how many agents each one runs. Then wait for my go-ahead.
```

Nothing enforces that instruction. Permission policies cover the tools that a run's agents call, not the start of the run. To rule runs out, set `workflows` to `{"type": "disabled"}`. Workflows need the `multiagent_20261001` type, which Amazon Bedrock lacks.